**Q: I inherited a big service that assembles Messages API requests and I suspect it edits old turns. Can Claude Code audit it for me?**

Yes. Run `claude update` first, then run this prompt in Claude Code inside the repository that builds your requests:

```text
/claude-api preserved-thinking-migration
```

The audit matters on models with preserved thinking, such as Claude Opus 5.5, where a thinking block sent back from an earlier turn is tied to what came before it. Changing that content fails the prefix check and can produce a 400 error. With a different coding agent, give it Anthropic's guidance on changing tools or instructions without failing the prefix check, and ask it to fix every place where the code changes `system`, `tools`, or an earlier message between requests.